**Briefing for Implantable-Device Teams: Withdrawal Provisions**

*Subject:* What the NIH/FDA clinical trial protocol template expects when a participant in an implantable-device study is withdrawn or discontinued. The template is the file `FDA-Clinical-Protocol-Template.md`, an asset of the clinical-trial-protocol skill in Anthropic's `anthropics/healthcare` repository.

*Device-specific information.* Section 7.2, Participant Discontinuation/Withdrawal from the Study, adds a requirement for studies of implantable devices. The protocol should discuss any pertinent information that withdrawn or discontinued participants will be given. The template's examples are whether and how the device can be removed, how to replace batteries, how to obtain replacement parts and whom to contact.

*Reasons for discontinuation.* As in any trial using the template, 7.2 lists the reasons participation may be discontinued. Distinct criteria for individual participants and for cohorts may be appropriate. In that case the two sets are listed separately and the difference between them is stated clearly.

*Follow-up without the intervention.* Ending the study intervention need not end participation. A participant may discontinue it and stay in the study for follow-up, particularly for safety and efficacy endpoints if applicable. Authors should consider requiring separate documentation for the two situations.

*Records.* A dedicated Case Report Form (CRF) page should hold the date and the specific underlying reason. The reason matters because it may bear on whether that participant's data enter the analysis of results.

*Boundaries.* Replacement of participants who withdraw or discontinue early is discussed in 7.2, if replacement is allowed. The handling of those participants in the data analysis is kept out of 7.2 and written in Section 9, the statistics chapter.